MVB Bank's second digital worker exists to find where the bank's existing workers fit. A digital worker is MVB's term for a reusable automation. According to Anthropic's case study on the bank, this one does three things: it guides a team through mapping its process, it spots where the process can improve, and it recommends solutions drawn from the technology and digital workers that MVB already has.